**A user's token is valid but doesn't include the scope my tools require. Should my verifier just fail it?**

Don't reject it for that reason. When the token verification in a Model Context Protocol (MCP) server rejects a token, the client receives a `401`. That is the wrong response for a valid token that only lacks a scope.

Take the `scope` values from the token introspection response (the authorization server's report on an opaque token) and pass them to the MCP SDK. The SDK answers a missing scope with a `403` challenge, which lets the client request the scope it needs. Keep rejection for failures of the other checks: `active` isn't `true`, `aud` is missing or lacks the expected audience, or `exp` is missing or has passed.